**Briefing for plant staff: reading backflush results from Claude for Manufacturing**

*What was run.* When the data-consolidate skill of the Claude for Manufacturing plugin joins your exports, it directs Claude to apply a backflush check to the operation actuals, the rows that hold hours booked and quantity completed for each operation of a production work order. The question is whether those hours were measured or were posted from the standard time in the routing. The check runs after the join, in code, and covers every actuals row.

*The two values you will see.* A row marked `probable_standard` has hours that look posted. Any row that does not receive that mark is labeled `recorded`.

*Where the evidence is.* Look at the `confidence_reason` field. It identifies which work orders were involved, gives the per-unit values, and states how far apart they are as a percentage.

*A caution about `recorded`.* Some exports book one lumped hours figure without separating setup from run. There is no way to test such a figure against a routing's run standard, the run time per unit. The skill has Claude note this in `confidence_reason` and keep the row as `recorded`, so that label can appear on a row that was never compared with the standard.

*What the flag does not establish.* The skill's own wording for `probable_standard` is "Probable, not proven." The flag reports how the numbers look, and your plant may know that the hours were in fact measured.

*How to settle a flagged row.* The report points to two things that would decide it. One is the operation's labor tickets. The other is the ERP's backflush setting for the work center concerned.